Claude Platform on AWS has 11 models that support async tools on the Messages API. The feature lets your application mark a slow tool call as running and return its result in a later message. The supported models are Claude Fable 5.2, 5.1 and 5; Claude Opus 5.6, 5.5, 5 and 4.8; Claude Sonnet 5.6, 5.5 and 5; and Claude Haiku 5.5.